Under the name Setup repairs, MCP tunnels in Claude Enterprise group two corrective actions: an operator runs setup a second time, or revokes a certificate authority (CA) that nothing uses. The CA is the credential that signs the server certificate, which identifies the proxy to Anthropic. When the setup component of the tunnel stack creates the certificates, a setup token lets it add, view, and revoke the tunnel's CAs. An Owner or Primary Owner creates that token in claude.ai with a lifetime of 1 or 7 days, and each token works for one tunnel.